A freelance bookkeeper repeats the same three chores with each new customer: she gathers their details, copies them into another app she uses, and gets an agreement signed. She wants these joined into one process.

The client-onboarding skill in the Paperform plugin for Claude is built for that sequence. According to the plugin's listing in the Claude marketplace, it sets up a client onboarding flow across three products: Paperform, Stepper and Papersign. The flow has three parts, and they match her chores one for one. An intake form collects the new client's information. A workflow records each new client in another app. An agreement is sent for signature.

With the Paperform plugin added to Claude, she asks for a client onboarding flow and describes her intake questions, the app that should hold the records, and her agreement.